**Q: I've been building on the Claude API for a while and I like trying betas early. If we move to Claude Platform on AWS, I assume we'll be waiting a few weeks for each new release to show up?**

No wait is expected, according to Anthropic. Its changelog says that new features and betas arrive on Claude Platform on AWS the same day they reach the Claude API. The statement names betas as well as new features, so it covers the early releases you like to try.

Claude Platform on AWS is the generally available offering that gives AWS customers the full Claude Platform through AWS, with AWS IAM authentication and a single AWS invoice. It runs on infrastructure that Anthropic manages.